**Telling teachers what to preserve when they adapt**

Teachers who change an AI-generated lesson need a principled way to tell which parts should stay. The k12-teacher-skills rubrics from Anthropic and Learning Commons therefore expect teacher-facing outputs to state explicitly which elements are non-negotiable, namely curriculum sequence, grade-level demand and discourse structure, along with the reasons. The evals README singles out this Output/Formatting (O) criterion, which is named designed for teacher adaptation.